**Q: My understanding is that Anthropic's marketing plugin suggests only a handful of hashtags per social post, around three to five. Correct?**

Yes. The social media post structure in the plugin's `content-creation` skill ends with 3-5 relevant hashtags, and it marks that element as platform-dependent.

Three elements come before the hashtags. The first line is a hook that grabs attention with a question, a bold statement or a number. The body follows, as either 2-4 concise points or a short narrative. After that comes the call to action (CTA), which tells the reader what to do next: comment, click, share or tag.